**Lab exercise: reading context awareness tags on Claude Haiku 4.5**

*Background.* Context awareness is a model's ability to track how much of its context window remains during a conversation. Only Claude Sonnet 4.5 and Claude Haiku 4.5 have it, and no other model receives the tags below. Claude Sonnet 4.5 is retired on Anthropic-operated platforms, while partner-operated platforms set their own retirement schedules. This exercise uses Claude Haiku 4.5 in an agent that inspects product photos through tool calls.

**Step 1: find the total.** The Claude API adds this to the system prompt of every request:

```xml
<budget:token_budget>200000</budget:token_budget>
```

*Task:* decide where your code should insert it. *Result:* nowhere. The API injects the tag, there is nothing to enable, and developers never send it. The figure equals the context window available to the request, 200k tokens on both models.

**Step 2: read an update.** Once a tool call completes, the API supplies a line such as:

```xml
<system_warning>Token usage: 35000/200000; 165000 remaining</system_warning>
```

*Task:* check the arithmetic. *Result:* 35,000 tokens are used out of 200,000, which leaves 165,000. A fresh update follows each tool call.

**Step 3: account for photos.** *Task:* say whether the product photos affect those numbers. *Result:* they do, because image tokens are included in these budgets.

**Step 4: check size from the application side.** The tags inform the model. Your own code needs a separate way to learn whether a batch of photos and instructions will fit. *Task:* name it. *Result:* call the token counting API to estimate token usage before sending the messages, then compare the estimate against the 200k window.